At a university IT department, project channels appear and disappear weekly. Dmitri had been editing his gateway's allow list by hand each time and kept falling behind.

When a list of exact subjects isn't practical, Claude Tag's Federated agent access allows a minimum check on the identity token: require your organization. Dmitri can write it either way:

- Require that `sub` start with the organization's **Subject prefix**, including the `/agent/` part: `wimse://identity.anthropic.com/org/<your organization ID>/agent/`.
- Pin `iss` (`https://identity.anthropic.com/agents`) together with `tenant`, which carries the same organization ID.

The prefix appears in the connect dialogs, such as **Connect a gateway**. The trade-off is breadth: this form accepts every agent in the organization, including agents in channels created later. Pinning exact subjects remains the stronger form, so Dmitri keeps that for any system where it's workable.